**Reusing an MCP tunnel or pulling from a private registry**

Two situations shape what goes into a Docker Compose deployment of an MCP tunnel in Claude Enterprise. When a tunnel already exists and you deploy it again, carry over its ID and domain unchanged into `TUNNEL_ID` and `TUNNEL_DOMAIN`. When the release has been copied into a private registry, swap the `us-docker.pkg.dev/anthropic-public-registry` addresses for those of the copies in `PROXY_IMAGE` and `TUNNEL_CLIENT_IMAGE`. Both cases are handled in the deployment directory's `.env` file.